**Q: While browsing public plugins in Claude, I assumed they're all shown the same way with nothing to tell them apart. Is there any marking on them?**

There is. On Claude's Plugins page, public plugins carry one of two labels: Verified or Community. Anthropic described the labels in the Claude changelog entry that announced the Plugins page, the single page that replaced the separate Skills, Connectors, and Plugins tabs. The labeling is stated for public plugins specifically. When you look through the public plugins on that page, check whether each one says Verified or Community. The Plugins page is available on the Free, Pro, Max, and Ultra plans.